A community manager at a climbing gym chain, Hana, can say exactly whom she wants to reach: members who stopped showing up. She also has a monthly mailing to rework and one member whose record holds the wrong home gym. Building audience rules by hand is the part she dreads.

The gym uses Customer.io, and the Customer.io connector for Claude covers all three jobs. Claude can create segments, which are audiences of customers, from plain-English definitions, so Hana describes the group in her own words. It can build and edit automations (campaigns), broadcasts, and newsletters, which handles the monthly mailing. It can also inspect and update customer profiles and attributes, so the member's record can be checked and corrected. Before each write, Claude names the account and workspace it will change and waits for her yes.